Reviewing a grading run for a travel agency's FAQ bot, an engineer counts 73 `True` entries among 100 questions, while the reported accuracy is 0.72.

The gap can come from error handling in `evaluate_end_to_end`, the Python function in the Claude Cookbook guide "Retrieval augmented generation" that has Claude Sonnet 5.5 judge each generated answer. If the judge's reply has no `<is_correct>` tag, a `ValueError` is raised and handled as follows:

```python
except ValueError as e:
    logging.error(f"Response parsing error: {e}")
    is_correct = "true" in response_text.lower()
    results.append(is_correct)
except Exception as e:
    logging.error(f"Unexpected error: {e}")
    results.append(False)
```

The fallback checks whether "true" appears anywhere in the reply and appends the outcome to `results`. It never increases `correct_answers`, the count divided by total questions to get accuracy, so a fallback `True` shows in the list only. Any other exception during judging records the question as `False`.